**Q: Am I right that Duvo's agents ask a person before risky steps and then remember the answer?**

A: You are. In the system that Duvo built on Claude for retail and CPG operations, high-risk actions require human approval. Once a human responds, the agent persists that decision for future runs, so the answer isn't limited to the run in which it was given. According to Anthropic's case study on Duvo, the effect builds over time: the system accumulates the operational judgment that used to exist only in people's heads.